A failed API request in the TypeScript Agent SDK can end a turn with a result message whose `subtype` still reads `"success"`. An app that branches on the subtype and nothing else would treat that failed turn as a good one. The signal that exposes the failure is a second field on `SDKResultMessage`: when the turn ended in an error of this kind, the success result has `is_error` set to `true`.